Long refactoring jobs on a payments SDK run through a Claude Sonnet 5.5 agent, and every job ends with the project's test suite. The developer wants a smaller bill and considers lowering the effort parameter, which governs the model's thinking, tool calling, and self-verification.

On long-horizon coding this is a real tradeoff. At `medium`, Claude Sonnet 5.5 scored about 7 points below its default, `high`, on Anthropic's SWE-bench Pro subset, for about 59% of the cost per task (2 runs each). On Anthropic's internal agentic-coding benchmark it scored 62.7% against 77.8% (1 attempt per task).

Re-running failures at higher effort turns the tradeoff back into a saving: run everything at a low setting, then repeat only the failed jobs at a higher one. This needs a reliable failure signal, here the tests, and each first-pass failure takes two runs' worth of time.